Fatima maintains an internal dashboard of plugin releases at a Claude Enterprise organization. She wants a column showing whether each newly uploaded bundle was checked and what the check found.

The data she needs is the `content_scan` object, which holds one version's content scan. It is a field of the PluginVersion object that the Plugins API's Create Plugin Version endpoint (`POST /v1/organizations/plugins/{plugin_id}/versions`) returns. An example response shows three keys, `assessment`, `reason` and `status`:

```json
"content_scan": {
  "assessment": "warn",
  "reason": "credential_exposure",
  "status": "completed"
}
```

In that example the status is `completed`, the assessment is `warn`, and the reason given is `credential_exposure`. When the version has not been scanned, `content_scan` is null, so her dashboard tests for null before reading the three keys and labels those rows as unscanned.